Reaching Claude Models on Google Cloud (Anthropic managed) from an SDK takes a dedicated client, currently in beta, whose name depends on the language. Go code calls `googlecloud.NewClient()`, while Java code uses `GoogleCloudBackend`. PHP has `Anthropic\GoogleCloud\Client`, Ruby has `Anthropic::GoogleCloudClient`, and Rust has `google_cloud::Client`. In C# the client is `AnthropicGoogleCloudClient`. Python and TypeScript share one name, `AnthropicGoogleCloud`.